**Q: I'm new to being a Claude Enterprise admin and not much of a data person. Can I just type what I want to know about our usage?**

You can. Claude Enterprise analytics accepts questions in plain language. Anthropic's example is asking which teams doubled their usage this month. The answer comes back as charts, and you can export those charts. Plain-language questions are one of the new analytics and cost controls for Claude Enterprise, alongside a dashboard of usage and cost by group and user, Claude Code value and usage tabs, and spend alerts for admins and users.